# Questions before piloting skill scanning with one group

*For administrators of Claude Desktop on third-party (3P) who use the Enterprise Admin Console.*

**Is scanning already running?**
No. It stays off until an administrator enables it. Once on, it examines the skills that users create or upload in the app for signs such as data exfiltration, credential exposure, or hidden code execution. Uploaded plugins are included in Claude Desktop 20.10192.0 or later.

**Can one group try it first?**
Yes. A group's permission policy has a **Skill and plugin security scanning** switch, and its setting takes priority over the organization's setting for that group. For the whole organization, go to **Organization settings**, open **Capabilities** under **Desktop 3P**, turn on the switch under **General restrictions**, and click **Save changes**. Devices pick up either change at the app's next configuration check, so users don't have to relaunch.

**Where do the files go?**
The app sends the text of the skill's or plugin's files to a Claude model on your organization's own inference provider. It authenticates with the same credential as the user's sessions.

**Who pays?**
Your organization does, through its inference provider. Scan tokens are also counted against the user's token limit.

**What might pilot users notice?**
Two side effects come with the feature. Claude Desktop turns away skills and uploaded plugins that exceed its size limits or contain file types that it doesn't accept. It also alters some characters in the ones that it does accept, which can break a skill or plugin.